**The refresh worked but my secret store write failed**

*Claude returned new Linked billing tokens, then our store was down. Can I just rerun the refresh?*

No: the refresh token you sent has been replaced, so only the write should be repeated. Anthropic's Python sample for Linked billing (Claude Platform OAuth beta) tries it up to 5 times, sleeping between attempts:

```python
for attempt in range(5):
    try:
        save_tokens(connection_id, tokens)
        return tokens.access_token, tokens.expires_at
    except OSError:
        if attempt < 4:
            time.sleep(2**attempt)
```

`save_tokens()` is your own storage function and `tokens` holds the new pair. `OSError` is a placeholder, so substitute your store's error type. When all five writes fail, the sample raises `RefreshOnHoldError` with its `new_tokens` attribute set. Those are the tokens you still need to get into storage.